**We prototyped Managed Agents environments by clicking through the Claude Console and are now scripting them. Any default that changes when we move to the API?**

Yes, the network setting flips. The Claude Console's form for creating an environment starts with **Limited** selected and nothing else allowed. A create request to the Claude Managed Agents API (beta) that omits `networking` gets `unrestricted` instead, which is full outbound access except for a general safety blocklist. A script that skips the field therefore produces a far more open sandbox than the form's starting point. Set it explicitly every time, as in this Python call:

```python
environment = client.beta.environments.create(
    name="locked-down",
    config={"type": "cloud", "networking": {"type": "limited"}},
)
```

That configuration allows no hosts until you add some.